A plant manager has just finished answering setup questions for Claude for Manufacturing and has a list of what is still missing. Her shop runs several systems, and she wants to know what her choices are for hooking up the ones the plugin did not test.

Step 12 of the plugin's `onboarding` skill, called Connector options, covers this. It runs once, after the gaps list, and goes over every system the plant named in Step 1 except the four supported connectors: Microsoft 365, Oracle NetSuite, Infor M3 and Autodesk Fusion. For each remaining system it reports what exists, so that the plant can make the choice. The step never connects anything. The manager comes away with information about her options, and every system is still as unconnected as it was before.